Marta runs a small translation agency and is writing a Model Context Protocol (MCP) server that offers a reusable "translate this contract" prompt. The template has two blanks, the source text and the target language, and she has been describing them in a free-text comment that no client can read.

In the MCP 2026-07-28 schema, each blank belongs in the prompt's `arguments` list as a `PromptArgument`, the type that describes an argument a prompt can accept. It has four fields:

```ts
interface PromptArgument {
  name: string;
  title?: string;
  description?: string;
  required?: boolean;
}
```

Only `name` is mandatory. The other three carry a question mark, so Marta may leave any of them out. An entry as short as `{"name": "target_language"}` is valid, and she can add `title`, `description` or `required` wherever they help.